**Q: Grid-wide install of Claude Tag. Guest setting is Channel only. Partner-hosted Slack Connect channel gets no replies. Bug?**

No, that behavior is expected. Claude Tag doesn't answer in a Slack Connect channel (one shared with another company) when two conditions are both true: Claude is installed for your whole Slack Enterprise Grid organization rather than per workspace, and none of your own workspaces hosts the channel. This holds even after you've turned Claude on for Slack Connect channels by setting **How should Claude work in channels with guests** to **Channel only** or **Full access**. Claude posts no notice in this case, so the mention simply goes unanswered. When troubleshooting, confirm how the app was installed and which workspace hosts the channel.